An account manager gets an email from a buyer who wants a lower price on a job that was quoted last week. He could start over with a fresh document, but then two versions would exist. In the Claude for Manufacturing plugin, saying "the customer came back on price" calls up the quote-build skill, which has a fixed way of handling a counter.

Claude revises the existing quote in place and adds a change record that preserves what changed and why. The skill forbids two things at this point: Claude never creates a second quote, and it never reopens CAD. Its quick-start line reads, "On a counter: revise in place with a change record. Never a second quote, never reopen CAD". The account manager ends up with one quote and a record of the revision behind the new number.